**A notification feature plus edits nobody requested**

The request was to add email notifications. The commit also repairs an adjacent helper, broadens an unrelated option and includes several additional test files. Extras like these sometimes appear when Claude Fable 5.1 implements a loosely specified feature. Stating the exclusions directly in the prompt is the remedy: Anthropic's scope instruction substantially cuts both the additions and the committed test code, without a measurable effect on whether the task succeeds.